**Deprecated MCP features get dropped the moment the twelve months run out, right?**

That is a misreading. In SEP-2596, the Model Context Protocol's feature lifecycle and deprecation policy (created 2026-04-17), the minimum deprecation window is a floor and not a deadline. Its end makes a feature eligible for removal, and nothing happens automatically. A feature may remain Deprecated, still in the specification, for much longer than the window.

The window is at least twelve months, counted from the release of the specification revision that first marks the feature Deprecated, and it can be shortened only for an active security risk. The actual removal is a decision that the Core Maintainers take at their discretion during release preparation. Treat a listed "earliest removal" as the first point at which removal is allowed.